Take a 2,000-token block of instructions that a Claude API application reuses. It passes the 1,024-token bar of Claude Sonnet 4.6, Claude Sonnet 5, Claude Opus 4.8 and Claude Opus 4.1. It falls just short of the 2,048 tokens that Claude Mythos Preview and Claude Opus 4.7 need. On Claude Opus 4.5, Claude Opus 4.6 and Claude Haiku 4.5 it is less than half of the required 4,096 tokens, the largest figure of all. These per-model bars are the minimum cacheable prompt lengths of Claude prompt caching.